Two hazards affect a cost sum over independent `query()` calls, those without `resume` or `continue`, in the TypeScript Claude Agent SDK. One call can yield multiple results that each carry its running total, so adding them all overcounts. A crash can also leave a final result with the cost zeroed, which would erase a good value. Keeping the last nonzero `total_cost_usd` per call avoids both, and adding it after the catch block counts failed calls too. The outcome is an estimate, not billing data.

```typescript
let callCost = 0;
try {
  for await (const message of query({ prompt })) {
    if (message.type === "result" && message.total_cost_usd > 0) {
      callCost = message.total_cost_usd;
    }
  }
} catch (error) {
  console.error(`Call failed: ${error}`);
}
totalSpend += callCost;
```